# Interview notes and open-ended survey responses compared

Anthropic's product-management plugin includes a skill called synthesize-research, which gives Claude guidance for two kinds of free-form user feedback. It treats open-ended survey responses like mini interview notes, so the two routines overlap.

| | Interview notes | Open-ended survey responses |
|---|---|---|
| First pass | Separate behaviors (what participants do) from attitudes (what they think or feel), note context, flag workarounds | Code each response with themes |
| Counting | How many participants mentioned each theme | How often each theme appears across responses |
| Quotes | Specific, vivid, verbatim statements | Representative quotes for each theme |
| The unexpected | Surprises that challenged prior assumptions | Themes absent from the structured questions |

On the interview side, context means when, where, with whom and how often something happened. Workarounds deserve a flag because the skill regards them as unmet needs in disguise. Interview quotes are credited to a type of participant and not to a named person; the skill's illustration is "Enterprise admin, 200-person team" in place of a first name. It adds that a quote is evidence only, while the finding is the researcher's interpretation of its meaning.

Counting across interviews belongs to cross-interview analysis, which begins after the individual interviews have been processed. Besides noting frequency and finding surprises, Claude is told to look for observations that recur across multiple participants, to identify segments where different types of users show different patterns, and to surface contradictions between participants, which often reveal meaningful segments.

For surveys, the skill singles out themes that respondents raise in their own words but that no structured question covered. Those are things the researcher did not think to ask about.